Hana, a museum's only developer, is in a hurry to connect Claude to the collection catalogue and wants starter code right away. She asks why the guidance she is using begins with questions.

She is working with `build-mcp-server`, the entry skill of Anthropic's mcp-server-dev plugin for building Model Context Protocol (MCP) servers. It tells Claude that its first job is "discovery, not code". The stated reason is that MCP servers come in many forms, and "picking the wrong shape early causes painful rewrites later." Claude is told not to start scaffolding until the skill's Phase 1 questions about the use case have answers, and to ask them conversationally in one batched message, not one at a time. Hana has a shortcut: if her opening message already answers those questions, Claude is to acknowledge that and skip straight to the recommendation.